A network engineer at a logistics company has tried blocking claude.ai at the gateway to keep personal accounts out. The block also locked out the dispatch team, who use the company's Enterprise account on the same domain. He needs to tell accounts apart, not websites.

Tenant Restrictions, available to members of Claude Enterprise plans and Console organizations, make that distinction. The work is split between two parties. The company's network proxy injects an HTTP header, `anthropic-allowed-org-ids`, into requests to Claude, and the header's value lists the UUIDs of the allowed organizations. Anthropic then validates the header and blocks access from any organization missing from that list. The engineer can replace his domain block with a header-injection rule, which requires TLS inspection, and put the company's organization UUID in the value.